Clarifying questions in Claude Cowork are how Claude closes gaps in context before work begins, and most non-trivial tasks start with one or two of them. This differs from chatting, where the user collaborates as they go and context shows up turn by turn. In Cowork, Claude goes off and returns with a completed artifact, so anything that might trip it up is raised through questions before it dives in.